Every Monday, a backend developer named Leila launches half a dozen Claude Code investigations. She opens each one afterward to switch it to plan mode and adjust the model, which is tedious.

Dispatch defaults in agent view remove that step. Agent view is the research preview screen for starting and watching background sessions, which are conversations that run without an attached terminal. Passing any of `--permission-mode`, `--model`, `--effort`, or `--agent` when opening it sets defaults for every session dispatched from that view:

```bash
claude agents --permission-mode plan --model opus --effort high
```

Each prompt Leila types into this view now starts a session in plan mode, on the `opus` model, at high effort. The `--effort` flag here accepts the same values as the top-level `--effort` flag of `claude`, including `ultracode`.